Rafael's MCP client connects to servers at two different universities. Each university's administrator gave him a client ID and secret, and he saved them in one settings entry called "credentials". After a user switched servers, the client sent the first university's secret to the second.

His setup is pre-registration, the MCP authorization approach in which the client ID, and credentials if they're needed, are arranged in advance. They can be built into the client or entered by the user.

Credentials belong to the authorization server that issued them. MCP clients must store them by `issuer`, the identifier in the authorization server's metadata such as `https://auth.your-server.com`, and must never use them with another authorization server. Rafael replaces the single entry with a table keyed by `issuer`, and the client looks up credentials for the current issuer only.